A scheduling agent built with Claude Managed Agents (beta) signs in to customers' calendars using stored OAuth tokens. The developer tries to read a saved token back through the API to debug a login failure and never sees the value. He also wonders whether his company's own encryption key protects it.

Both points have a direct answer on Claude Platform. Vault credential values, such as OAuth tokens and client secrets, are write-only and never returned in API responses, so the missing value is expected. They are encrypted with Anthropic's key even when customer-managed encryption keys (CMEK) are in use. Other Managed Agents data, such as agent configurations and sessions, does fall under the customer's key. He should debug without reading the value back and record vault credential values as under Anthropic's key.